An integration reads the Compliance API's Activity Feed with a Console Admin API key, then tries a file endpoint and is refused with a 403. The cause is the key type: content and directory endpoints demand scopes that an Admin API key from Claude Console cannot hold, and the response states which scope was needed. The fix is a Compliance Access Key with that scope, created in claude.ai by the primary owner or an organization owner. Standalone Claude Console organizations, those without a parent, have no way to create it.